Entries under `agent_identity.direct.audiences` each describe one receiver that can get agent tokens from a self-hosted Claude Managed Agents server. An entry holds an `audience` URL and `urls`, the URL prefixes of that receiver's MCP servers. The setting has no default and no environment variable, so write it in the settings file. Setting it turns agent identity on, which also requires an issuer and one signing key.

```yaml
agent_identity:
  issuer: https://identity.example.com
  key_file: /etc/cma/signing-key.pem
  direct:
    audiences:
      - audience: https://tickets.example.com
        urls:
          - https://tickets.example.com/mcp
```